`claude plugin` is the Claude Code shell command for installing and managing plugins. It takes the form `claude plugin <subcommand>` and runs from a shell or a script, outside any Claude Code session, so the `/plugin` panel never opens. The plural `claude plugins` is an alias that does the same thing. Inside a session, plugin commands take a different form: `/plugin` and `/reload-plugins`.

```bash
claude plugin install formatter@my-marketplace
claude plugins install formatter@my-marketplace
```

Both lines above run the same install.